# How to Keep Claude Code Working Until the Tests Pass

A `Stop` hook runs when the main Claude Code agent finishes responding, and it can refuse to let Claude stop. These steps build a command hook in Bash that does so when `npm test` fails.

**1. Choose how to block.** One way is to return JSON with `decision` set to `"block"` and a `reason` that tells Claude why to continue:

```json
{
  "decision": "block",
  "reason": "The tests still fail. Fix them before you stop."
}
```

Leaving `decision` out allows Claude to stop. The other way is to exit with code 2, in which case Claude receives the stderr message as the explanation, routed the same way as `reason`. Both ways also work in `SubagentStop` hooks.

**2. Guard against a condition that never resolves.** The input field `stop_hook_active` is `true` when Claude Code is already continuing because of a stop hook. Check it, or process the transcript, before blocking again.

**3. Write the script.** A command hook reads its JSON input from stdin:

```bash
#!/bin/bash
INPUT=$(cat)
ACTIVE=$(echo "$INPUT" | jq -r '.stop_hook_active')

if [ "$ACTIVE" = "true" ]; then
  exit 0
fi

if ! npm test >/dev/null 2>&1; then
  echo "The tests still fail. Fix them before you stop." >&2
  exit 2
fi

exit 0
```

This version doesn't block again while Claude Code is continuing from an earlier block.

**4. Know the built-in limit.** If you let the hook block repeatedly, Claude Code caps it. Once stop hooks have continued the turn eight times in a row, the next block is overridden and the turn ends. Every tool call by Claude resets that count. Set `CLAUDE_CODE_STOP_HOOK_BLOCK_CAP` to raise the cap.